Answers to patients' medical questions in MyChart, point-of-care insights for clinicians based on what is said in the exam room, and increased back-office automation were offered together as examples of what agentic AI could do in healthcare, all on one integrated platform. They illustrated the claim that an immediate opportunity exists to help every patient, clinician and health system operator. Epic's SVP of R&D, Seth Hain, made that claim when Anthropic's Jonathan Dahlberg asked what lay ahead for healthcare and AI.